**Denying unlisted hosts without a prompt in the Claude Code sandbox**

A user may want sandboxed commands in Claude Code to be refused access to every host outside the allowlist, with no prompt appearing to ask about an exception. Version 2.1.219 added a setting for this case. Under it, a non-allowlisted host is simply denied. The setting is named `sandbox.network.strictAllowlist`.